An engineering manager at a robotics startup keeps messaging new hires a folder of team instructions for Claude and asking them to copy it into place. Some forget, and the shared lab server that several people log in to has nothing installed at all.

Enterprise skills solve this for local and SSH sessions in Claude Desktop's Code tab. An enterprise skill is installed once on a machine and serves all of that machine's users. The placement rule is to install it where the session runs:

* **Local sessions**: each user's computer.
* **SSH sessions**: each remote host.

So the manager deploys the skills to every laptop for local work and separately to the lab server for SSH work. On a Linux server, each skill goes at `/etc/claude-code/.claude/skills/<skill-name>/SKILL.md`; macOS and Windows machines have their own paths.